A team writing a code-review bot on Claude Fable 5.1 wants its test runs to fail loudly whenever the harness alters earlier conversation turns. In another environment, the team would have the API discard the affected thinking than reject the request.

The Claude API offers a setting for this choice: `thinking.block_binding.prefix_mismatch_behavior`. It decides what happens to a thinking block that fails the prefix check, which a block passes only while the system prompt, tool list and earlier messages before it are unchanged. The setting requires the `thinking-binding-controls-2026-08-01` beta header.

There are two values to pick from:

- `"error"`: the API rejects the request with a 400 error.
- `"drop_block"`: the API drops the invalid blocks.

The team sends the beta header in both environments, with `"error"` in the tests and `"drop_block"` in the other one.